**What do I need to collect from the service owner before I write the code that registers their key with Claude Tag?**

Get the service's hosts and the secret, and pick a name. A request that adds a credential to a Claude Tag Bundle sends those three things, with the secret inside an `auth` object (`Auth` in C# and Go). This Python SDK example reads the secret from the `BILLING_API_KEY` environment variable:

```python
import os
import anthropic

client = anthropic.Anthropic()
secret = os.environ["BILLING_API_KEY"]

credential = client.beta.organization.claude_tag.bundles.credentials.create(
    "capp_011CZkZjLP1cWxj5EtMmdgbq",
    display_name="Billing API",
    allowed_hosts=["billing.example.com"],
    auth={
        "type": "bearer",
        "headers": [{"name": "Authorization", "value": f"Bearer {secret}"}],
    },
)
print(credential.id)
```

The first argument is the Bundle's `capp_` ID. Ask the owner for a secret with only the access that Claude needs. The Claude Tag API is a beta for Claude Enterprise organizations only.